Pasting a decoded Azure token into his notes, the author of a subtitle-cleanup tool notices an unfamiliar domain, `sts.windows.net`, in the issuer field. He wonders whether he must now find and supply signing keys by hand to get Claude access working.

He doesn't. That domain marks a v1.0 Microsoft Entra token, whose `iss` claim is `https://sts.windows.net/<TENANT_ID>/` where a v2.0 token would carry `https://login.microsoftonline.com/<TENANT_ID>/v2.0`. For Workload Identity Federation, which trades the Entra token for an Anthropic access token, register the federation issuer with the URL exactly as `iss` shows it, trailing slash included. Both URLs share one JWKS (the set of signing keys), so discovery mode works for either version. The relevant issuer fields are:

```json
{
  "issuer_url": "https://sts.windows.net/<TENANT_ID>/",
  "jwks": { "type": "discovery" }
}
```

The federation rule's `audience` and client ID claim also differ for v1.0 tokens.